**Five minutes, less the time Claude spends answering**

If a Claude API response takes three minutes to generate, two minutes of the default five-minute cache lifetime remain for the next request to start. Counting begins when the request that writes or reads the entry starts, and every use of the cached content renews the lifetime. Workloads whose long responses might push the following request beyond expiry should switch to the longer option, the 1-hour cache TTL of prompt caching.